**Q: I set `ANTHROPIC_BEDROCK_REGION`, and `ant` still isn't going to Amazon Bedrock. What should I check?**

Start with the version: Amazon Bedrock support in Anthropic's `ant` CLI requires 2.15.0 or later. On such a version, either `ANTHROPIC_BEDROCK_REGION` or the `--bedrock-region` flag selects Bedrock.

Next, look for a credential that matches sooner. `ant` uses the first match, and Bedrock sits near the end of the order, right after the Microsoft Foundry settings and just before the active or default profile on disk. An API key, an auth token, a named profile, Workload Identity Federation variables, or settings for Google Cloud, Claude Platform on AWS or Foundry would each win first. Running `ant auth status` shows which credential source was chosen.